An on-call helper written as a Go command-line program has a long loop that sends a request to Claude, executes whatever it asks for, appends the result and repeats. The author would like to delete it.

The Claude Go SDK's tool runner, in beta, handles that cycle and the conversation state. Suppose `checkService` and `readLogs` are tools built with `toolrunner.NewBetaToolFromJSONSchema`. They go first in `NewToolRunner`, as a slice; the request settings follow, nested inside `anthropic.BetaToolRunnerParams`.

```go
client := anthropic.NewClient()
ctx := context.Background()

runner := client.Beta.Messages.NewToolRunner(
	[]anthropic.BetaTool{checkService, readLogs},
	anthropic.BetaToolRunnerParams{
		BetaMessageNewParams: anthropic.BetaMessageNewParams{
			Model:     anthropic.ModelClaudeOpus5_6,
			MaxTokens: 1024,
			Messages: []anthropic.BetaMessageParam{
				anthropic.NewBetaUserMessage(anthropic.NewBetaTextBlock("Why is checkout slow?")),
			},
		},
	},
)

for message, err := range runner.All(ctx) {
	if err != nil {
		log.Fatal(err)
	}
	fmt.Println(message)
}
```

Every pass over `runner.All(ctx)` yields a message and an error, so test `err` each time. If a person must approve actions, a manual loop is the better fit.